**Engagement APIs and events for a Zoom Contact Center App**

`getEngagementContext` and `getEngagementStatus` are the two engagement APIs for a Zoom Contact Center App, according to the Contact Center Web Reference Map in the Zoom plugin for Claude (in Anthropic's knowledge-work-plugins repository). The map pairs them with three engagement events: `onEngagementContextChange`, `onEngagementStatusChange` and `onEngagementVariableValueChange`. All five names appear together under its heading "Engagement APIs/Events (Contact Center App)":

```
getEngagementContext
getEngagementStatus
onEngagementContextChange
onEngagementStatusChange
onEngagementVariableValueChange
```